A product manager's team embedded their help-center articles with Voyage AI months ago without labeling them as stored pages. Now an engineer proposes labeling incoming customer questions, and she worries that the new vectors won't work alongside the old ones.

The Claude Cookbooks embeddings guide covers both the proposal and the worry. For retrieval and search use cases, it recommends specifying Voyage's `input_type` argument when encoding queries or documents, in order to enhance retrieval quality. The value is `query` for queries and `document` for documents, and either one makes Voyage prepend a special prompt before the text reaches the embedding model. The guide also states: "Embeddings generated with and without the input_type argument are compatible." Her team's existing article vectors, made without the argument, are therefore compatible with new question vectors made with `input_type="query"`.